# Troubleshooting: Bundled Skills Missing or Behaving Unexpectedly in Claude Code

Bundled skills are the skills included with Claude Code, such as `/code-review`, `/batch`, `/debug`, `/loop`, `/claude-api` and `/doctor`. You invoke one by typing `/` followed by its name.

**`/workflow-authoring` is not available.** Most bundled skills are present in every session, but a few depend on a specific feature. This one is available only when dynamic workflows are enabled.

**Bundled skills have disappeared.** Check whether the `disableBundledSkills` setting is on, since it turns them off.

**`/doctor` can still be typed after bundled skills were disabled.** This is expected. The `/doctor` setup checkup stays typable when `disableBundledSkills` is on. Hiding it takes one of two extra steps: set the `DISABLE_DOCTOR_COMMAND` environment variable, or add a `skillOverrides` entry of `"doctor": "off"`.

**A bundled skill started without being typed.** Claude invokes some bundled skills automatically when they are relevant.

**A bundled skill does not act like a fixed command.** Bundled skills are prompt-based. They give Claude detailed instructions, and Claude orchestrates the work using its tools. Most built-in commands, in contrast, execute fixed logic directly.

**The `/doctor` report says nothing about usage.** The usage check covers the changes that `/usage` recommends to lower your plan usage, measured over the last 7 days. Confirm three conditions:

- Your plan is Pro, Max, Ultra, Team or Enterprise.
- Claude Code is v2.1.305 or later.
- Remote Control is not connected, because `/doctor` omits the check while it is.

When the check does run, Claude proposes the changes that it can make itself and reports the others as advice, such as a command for you to run.